**Q: I read that Claude Code 2.1.94 lowered the default effort level from high to medium for Enterprise users. Is that what happened?**

No, the change went the other way. Claude Code 2.1.94 raised the default effort level from medium to high. It applied to these groups: API-key users, users on Bedrock, Vertex or Foundry, Team users, and Enterprise users. Enterprise was therefore included, but its default became high in that release. The level is controlled with the `/effort` command, so a user in one of those groups who wants a level other than the default can set it there.